Maren administers her publishing company's Claude organization, and she has been asked to switch activity capture on from a setup script. She wants a single call that she can keep in version control next to her other provisioning steps.

The Claude API has an endpoint for this, Update Compliance Settings, which appears in the beta part of the API reference. It updates an organization's Compliance Settings, and its method and path are:

```
POST /v1/organizations/compliance_settings
```

The body carries one parameter, `state`. With `enabled`, the call turns on the Compliance API and starts capturing organization activity events. With `disabled`, both are turned off, apart from Access Transparency events, which continue to be captured. Because this is the beta listing, Maren marks the step as beta in her script's comments.